After changing only the write access list of a Claude Tag Bundle, you can see the read-only list in the same response. Adding the GitHub repository `acme/web` to `repositories`, for instance, returns a result that still shows `"read_only_repositories": ["acme/docs"]`, next to the new write list and the `bundle_id`. The object that the update returns has the type `bundle_repositories`. This is behavior of the beta Claude Tag API, which only Claude Enterprise organizations can use.